Suppose a company linked two Claude organizations in Anthropic's Verification Portal, its site for program applications, some time ago. Whoever applies next has to be an Organization Admin in both of them, and this is true on Claude Models on Google Cloud (Anthropic managed), Claude Platform on AWS, and Claude Platform alike. On Claude Platform, that person also signs in with a work email on the company's own domain and cannot apply from an individual account. These requirements precede an application for Enterprise Frontier Safeguards (EFS), in beta.